**Incident review: the agent that wrapped up too soon**

*What happened.* A Python agent running `claude-opus-5-6` on the Claude API kept delivering its final report with much of its allowance unused. It used a task budget, a beta feature (header `task-budgets-2026-03-13`) in which `output_config.task_budget` gives the model an advisory token countdown across an agentic loop.

*Cause.* After every response the harness lowered `task_budget.remaining`, while also resending the full conversation. The model therefore received an under-reported budget, the countdown dropped faster than it should have, and the model finished earlier than the budget allowed.

*How the server counts.* Payloads grow because history is resent, but the budget shrinks only by generated tokens and previously unseen content. Take a 100,000-token budget with one `bash` tool. A first request spending 5,000 tokens on thinking and a `tool_use` leaves about 95,000. A second adds a 2,800-token tool result and 4,000 generated tokens, 6,800 in all, leaving about 88,200. A third adds a 1,200-token result and a 6,000-token report, 7,200 in all, leaving about 81,000. The client does not need to adjust anything along the way.

*Fix.* The per-request decrement was deleted. The spent figure now changes only when the harness compacts, that is, when it replaces earlier messages with its own summary. At that point it builds:

```python
# Tokens spent before compaction, tracked client-side
tokens_spent_so_far = 45000

output_config = {
    "effort": "high",
    "task_budget": {
        "type": "tokens",
        "total": 128000,
        "remaining": 128000 - tokens_spent_so_far,
    },
}
```

Here `tokens_spent_so_far` is the usage of messages removed from the history, so `remaining` is 83,000 and holds that value until the history is replaced again.